Request code that never mentions reasoning settings does not prove that no reasoning is being paid for. On the Claude API, a model whose default runs thinking will do so when both parameters are left out, and the resulting tokens are an output-token expense that nothing in the code announces. Anyone profiling spend should check the current default for the model in question instead of assuming it. The two omitted parameters to look for are `thinking` and `effort`.